The Cora plugin, listed in the Claude Marketplace, lets users ask Claude which accounts are at risk this quarter and what to do about them. Cora's listing also names four kinds of output that users can generate: QBR (quarterly business review) summaries, prep docs, account briefs and dashboards. All four are produced from live data, according to the listing.